**My DMs with Claude don't show under Engaged. Bug?**

*I message Claude one-on-one in Slack constantly, and my Claude account is connected. I expected all that to push up the Engaged share in Claude Tag analytics.*

That's the intended behavior. The split by kind of work at `claude.ai/analytics/claude-tag` covers channel spend, divided into Engaged, Proactive, Scheduled and Monitoring. One-to-one DMs from members who have connected a Claude account are left out of it, because they bill to the sender's own seat instead of the organization's usage balance.

Your DMs therefore count against your seat's usual limits. If you @-mention Claude in a channel thread, that is channel work, which bills to the organization and appears under Engaged.